**Q: A colleague told me token-efficient tool use cuts Claude's output tokens by 70% on a typical workload. Should I budget for that?**

That number is the maximum, not the typical result. When Anthropic announced token-efficient tool use for Claude 3.7 Sonnet on March 13, 2025, it said the feature, which lets the model call tools in a token-efficient manner, reduced output token consumption by up to 70%. The average that Anthropic reported was much lower: early users had seen a reduction of 14% on average. Both figures are Anthropic's own, both concern output tokens, and both were given for Claude 3.7 Sonnet, on which the feature launched in beta.